**`pricing.models` and the release-time list prices**

`pricing.models` gives a self-hosted Claude Managed Agents server the `input` and `output` price of a model, in US dollars per million tokens. The server uses these prices to compute a session's cost for session budgets. Defaults come from Anthropic's list prices as of the server's release, and any model omitted from the map keeps them. The setting is file only, and each price in the settings file is written in quotes.